**Q: We haven't decided between the two bring-your-own certificate options for our Claude Enterprise MCP tunnel, but I'd like to create the root this week. Is there a key type that keeps both doors open?**

Create it with ECDSA on P-384, which is the choice for a new certificate authority (CA). It fits the key requirement either way: "Your own CA" accepts ECDSA only (and no passphrase), while "Your own server certificate" accepts ECDSA or RSA of at least 2,048 bits. An RSA root would limit you to the second option.

The accepted named curves for an ECDSA CA key are P-256, P-384, and P-521. If you later pick "Your own CA", remember that the CA also needs more than 90 days of validity remaining.